**Q: Usually only the final call in a browser turn produces anything interesting, like the page text. Could I reply to just that one and save some payload?**

No. With Claude's browser use tool (`browser_toolset_20260801`), every `tool_use` block needs its own `tool_result`, and the Claude API rejects your next request if any call goes unanswered. A click can get a short line of text, but it has to get something.

The same rule covers calls you can't or won't perform. When Claude names a member tool that your executor (the code driving the browser) never implemented, or one your application disabled, return an error result for that block, with `is_error: true` and a text description, instead of dropping it.